Which part of a broken Claude stream is usable depends on the kind of content that was in progress. Say a Messages API response delivered a sentence of prose and then failed halfway through the JSON input of a tool call. The unfinished call is a `tool_use` block, and partial recovery is impossible for it, as it is for an unfinished `thinking` block. The client resumes from the latest `text` block, in this case the sentence of prose. If the tools were strict tools, or structured outputs were in use, the whole request is repeated.